`next_page_token` is a pagination token in Zoom's REST API, and it is not the same thing as the "cursor" pagination used by GraphQL. The Zoom plugin for Claude, a partner-built plugin in the anthropics/knowledge-work-plugins repository, names confusion between the two as a pitfall seen in forum threads. The warning appears in the plugin's `graphql-queries.md` example under the heading "Pitfalls Seen In Forum Threads".